**Is there an Anthropic-side allowlist for outbound traffic from self-hosted sandboxes in Claude Managed Agents?**

Outbound access isn't decided on Anthropic's side when you self-host. In Managed Agents (beta), your own VPC and firewall rules determine what a self-hosted sandbox can reach on the network.

Leaving egress (outbound traffic) open is risky, since a compromised tool execution can then connect to arbitrary external hosts. List the endpoints that your tools require and allow only those. For example, if the agent's tools call one internal API and one package mirror, your firewall rules should permit those two destinations and block the others.

If you use Managed Agents through a cloud platform, also run tool calls where they can't reach the cloud metadata server or the worker's cloud credentials.